Access to Enterprise Frontier Safeguards (EFS, beta) on Claude Models on Google Cloud (Anthropic managed) reaches past the workspaces you plan to put on EFS, and parts of it are lasting. In a Claude Console organization that has EFS, you can't switch off the Compliance API yourself. Access Transparency, the record of Anthropic personnel access to covered data, stays on once it turns on. Any copies of API requests and responses already kept remain after you reconfigure workspace or organization settings.